Rate limits and spend limits are the two kinds of limit that the Claude API enforces. A rate limit caps how many requests and tokens an organization can use per minute, and a spend limit caps its monthly cost for API usage. Anthropic's stated reasons for enforcing both are to prevent misuse and to manage capacity.